Sometimes the main conversation in Claude Code should have one prompt cache time to live (TTL) while requests outside that conversation have another. `ENABLE_PROMPT_CACHING_1H`, which asks for a 1-hour TTL, is not the tool for choosing the two separately. That job belongs to a pair of environment variables, `CLAUDE_CODE_PROMPT_CACHE_TTL` and `CLAUDE_CODE_SUBAGENT_PROMPT_CACHE_TTL`. If they are set together with `ENABLE_PROMPT_CACHING_1H`, the pair wins, unless `FORCE_PROMPT_CACHING_5M=1` overrides them.